**A password ended up inside a compaction summary. How far does the cleanup go?**

*A user pasted a database password early on, and the Claude conversation has been compacted since. I'd hate to lose the thinking.*

Lose it: safety and privacy outrank preserved thinking. A secret, or personal data you must delete, comes out of every message and summary holding it, and out of `system` and `tools`. Where a compaction block contains the text, delete that block and start from a summary you write yourself. Then delete each `thinking` and `redacted_thinking` block after the text's first appearance, or all of them if it was in `system` or `tools`.

If your harness redacts already-sent turns as a matter of routine, change it to redact before the first send.